Where a purchase is made determines whether a small team can use the lower seat minimum that Anthropic announced on July 16, 2026. The purchase has to be made on claude.ai, and in one of the locations where the plan is available. When both are true, a buyer can order as few as two seats, down from five, on a new Claude Team plan.